Giving Claude access to local file systems, browsers, and native applications takes a component that is installed locally on the user's machine. Anthropic's name for these components is desktop extensions, and the Claude desktop app is where they are supported, alongside web-based connectors such as Google Drive and Slack.